A bioinformatics student loads a large expression matrix on her laptop. Partway through clustering, the run dies and leaves this behind:

```
failed: oom
```

Claude Science (in beta, on paid Claude plans) was running her code in the virtual machine on her own computer, and that virtual machine has a memory limit. The message `failed: oom` means the code ran out of memory. The same problem can also appear as **Out of memory**.

The fix has two steps, in this order. She first raises the memory limit for the virtual machine. Then she asks Claude to try again, with a message such as "I raised the memory limit. Please run the clustering again."